**`agent_toolset_20260401` for a writer agent**

`agent_toolset_20260401` is the tool type that the Claude Cookbook Outcomes guide (May 3, 2026) passed in `tools` when creating its writer agent in the Claude Managed Agents beta. Its `configs` list named four tools: `web_search`, `web_fetch`, `read` and `write`. The writer's system prompt told it to save the finished brief to `/mnt/session/outputs/brief.md`. In Python, the argument to `client.beta.agents.create` looks like this:

```python
tools=[
    {
        "type": "agent_toolset_20260401",
        "configs": [
            {"name": "web_search"},
            {"name": "web_fetch"},
            {"name": "read"},
            {"name": "write"},
        ],
    }
]
```